**Q: Listing roles and groups via the Compliance API. 403. Which scope?**

You need `read:compliance_org_data` or `read:org_audit`. The same pair applies to the organizations, roles, groups, effective-settings, and Security posture endpoints. Without either, the response is a `permission_error` such as:

```text
Missing required scopes. Got: ['read:compliance_user_data'] Needed one of: ['read:compliance_org_data', 'read:org_audit']
```

Two setups commonly cause it. One is a Compliance Access Key (`sk-ant-api01-...`) created without `read:compliance_org_data`. The other is a Console Admin API key (`sk-ant-admin01-...`): a key created on the Admin keys page in the Claude Console can't hold that scope, so it can't read organization metadata. In both cases, create a new Compliance Access Key with `read:compliance_org_data` selected.